**Q: I always figured that lowering `max_tokens` is how you get shorter answers from the Claude API. Is that right?**

No. The model never sees `max_tokens`, so a response that hits the ceiling is cut off mid-thought with `stop_reason="max_tokens"`. Leave the value generous and specify the exact output shape in the prompt, with a filled-in example. In Anthropic's Python SDK, with `MODEL` as your model string and `claim` as an insurance claim record:

```python
r = client.messages.create(
    model=MODEL,
    max_tokens=4096,
    messages=[{
        "role": "user",
        "content": (
            f"Claim {claim['id']}: {claim['summary']}\n\n"
            "Respond with exactly one line and nothing else:\n"
            "DECISION: <APPROVE|DENY|SUPERVISOR|FRAUD> | AMOUNT: $<n> | REASON: <≤20 words>\n"
            "Example — DECISION: APPROVE | AMOUNT: $3700 | REASON: covered collision, "
            "clean history, within authority."
        ),
    }],
)
```

The template and the sample line tell the model precisely what a complete answer looks like.